**What Sign Out User leaves running**

The Claude API's Sign Out User endpoint (`POST /v1/organizations/users/{user_id}/sign_out`) ends sign-in sessions, trusted devices and the OAuth tokens issued for the calling organization, but three things are outside its effect. It does not end API keys. It does not end OAuth tokens that were not issued for the calling organization. It also does not end the member's Claude Code cloud sessions and routines. The endpoint is in beta for Claude Enterprise organizations.